Taking Claude from prototype to production in regulated healthcare is the subject of an on-demand session from Anthropic. Its account includes the approaches that worked, the ones that didn't, and the way trust was built in a high-stakes care delivery context. Victor Hunt, Zingage's co-founder and CEO, gives this walkthrough of his company's architecture and deployment in the webinar titled "From 0 to 1: How Zingage Built AI-Powered Home Care on Claude."